**Which uses of Claude Opus 5.6 need more terms**

Whether an eligible organization signs anything further for Claude Opus 5.6 under Legacy ZDR (legacy zero data retention) depends on how it uses the model. Internal use needs nothing more once the Anthropic account team has confirmed eligibility, and neither do non-promptable offerings. The split is the same with direct access or through a cloud provider. Only promptable offerings carry a prerequisite, waived when existing signed terms cover the model: acceptance of the Platform Zero Data Retention terms.